An image for a sports-statistics agent has Git 2.38 or later, `curl`, `jq`, and ripgrep, and it has served well under plain containers. The team is now taking it to a cluster and wants to know whether the package list changes.

It grows by one. A custom sandbox image that is used on Kubernetes with a self-hosted Claude Managed Agents server also needs `nc`, because the sandbox's startup checks use it. Having any program named `nc` is not sufficient. The installed one must support all three of these:

- the `-z` option
- the `-w` option
- IPv6

The team therefore confirms that the `nc` in its base image covers those three, and installs one that does if it falls short. The requirement is specific to Kubernetes, and the four other packages are needed in every custom image.